A developer of an interactive fiction game isn't sure whether her code alters past turns at all. She has been pasting two request logs side by side and squinting for differences.

The first two steps of `/claude-api preserved-thinking-migration`, a subcommand of the `claude-api` skill in Claude Code, replace that work. They concern the prefix: the `system` prompt, `tools`, and messages ahead of a `thinking` block. Under preserved thinking on the Claude API, the block is valid only while that prefix is unchanged.

Scope comes first. The skill determines whether the integration is affected, then sends three test requests to verify that the API reports an edit made on purpose. These are billed requests, sent after she approves the stated cost.

Find follows. The skill captures a few of the game's own multi-turn sessions, diffs each request against the next, and lists every spot in the code that edits the prefix.